Steps 3–4 of Run 1 of the Claude Code Migration Kit translated 5 files of toml 0.10.2 from Python to TypeScript against the amended rulebook. The TypeScript compiler, tsc, ran in-loop, so Step 4 dissolved into Step 3. It caught exactly 2 cross-file errors: a duplicated type alias and a callback signature narrower than the duck typing of the Python code. Both were fixed in one referee round.